Priya runs a small events team and spends her mornings hunting for one venue quote that might be in an email, a shared document, or a chat thread. Her workaround is four browser tabs and a lot of copying into Claude.

The Microsoft 365 connector removes that copying. It links Claude to SharePoint, OneDrive, Outlook, and Teams, so Claude can search, analyze, and act on information there using the access her own Microsoft 365 account already has. She doesn't need to change plans to get it, because the connector is available on every Claude plan: Free, Pro, Max, Ultra, Team, and Enterprise. What she can reach depends on her account type. SharePoint and Teams need a work or school account that her organization has set up, while a personal Microsoft account connects only Outlook and OneDrive.